The enforcement fields on a Claude Platform user profile report restrictions and bans that Anthropic has opened. Anthropic can add values to them, so code needs a fallback for each field when the value is unfamiliar:

| Field | Fallback |
| --- | --- |
| `enforcement_status` | `restricted` |
| `enforcement_actions[].type` | `restriction` |
| `enforcement_actions[].reason` | `unspecified` |
| `enforcement_actions[].action` | `null` |